**Troubleshooting: Claude's answer has no citations to my `search_result` blocks**

*Symptom.* Your application sends its own documents to Claude as `search_result` blocks, the Claude API content type for citable retrieved text, but the answer shows few citations or none. Work through these checks in order.

*1. Citations were never turned on.* The `citations` field is optional and the default is disabled. A block with only `type`, `source`, `title` and `content` has every required field, yet it doesn't ask for citations. Add this to each block:

```json
"citations": {"enabled": true}
```

*2. The blocks disagree.* Every search result in one request has to share the same setting. If one retriever in your pipeline enables citations and another leaves the field out, the request breaks this rule. Apply the setting in one place, after you merge results.

*3. The prompt demands only JSON.* A request for JSON and nothing else can produce a response with few or no citations, even when every block is configured properly. Test the same blocks with an ordinary question to see whether the output format is the cause.

*4. You are reading Managed Agents events.* In Managed Agents, `agent.message` events carry no citations. That product also takes `search_result` blocks only inside tool results, each with `citations.enabled` set to `true`.

*What isn't needed.* Adding an instruction such as "please cite your sources" is unnecessary. With citations enabled on a supported model such as `claude-opus-5-6`, citing is automatic. Citations are attached to the response text blocks that use your content, so inspect those blocks.